A crossword publisher's clue-checking agent keeps a running list of clues it has already used, carried over from one session to the next. A developer tidying the job loop deletes an argument that looks optional, and from then on those sessions fail as soon as the job is claimed.

The deleted argument was the work item's `secret`. In Claude Managed Agents with a self-hosted sandbox, tools run on your own infrastructure, and your worker claims work items from Anthropic's queue. The worker uses each item's secret to mount the memory stores attached to the session, and a session with memory stores fails at claim time without it. Pass it through on every call to the item handler:

| SDK | Argument |
|---|---|
| Python `handle_item` | `work_secret=work.secret` |
| TypeScript `handleItem` | `workSecret: work.secret` |
| Go `HandleItem` | `WorkSecret: item.Secret` |

The secret is a per-session credential, so never log it.